Marcus wants his agent to ping a team dashboard while it works. The dashboard service goes down now and then, and he is unsure whether a network call belongs inside an agent callback at all.

Hooks in the Claude Agent SDK, the callbacks that run on agent events, can perform asynchronous operations such as HTTP requests. The rule is to catch errors inside the hook instead of letting them propagate. In Python he logs the failure without raising, and in TypeScript he doesn't re-throw. A Python version looks like this, where `_send_webhook` is his own synchronous function that POSTs to the dashboard:

```python
async def webhook_notifier(input_data, tool_use_id, context):
    try:
        await asyncio.to_thread(_send_webhook, input_data["tool_name"])
    except Exception as e:
        print(f"Webhook request failed: {e}")
    return {}
```

When the dashboard is unreachable, the hook prints the error and still returns `{}`.